If the typed builder method for a documented Claude API body parameter can't express the value you need, the Anthropic Java SDK lets you hand that method raw JSON. The limit is on Messages requests: `model`, `maxTokens` and a non-null `thinking` value are read by the SDK before anything is sent, and an `AnthropicInvalidDataException` comes out of `create()` or `createStreaming()` if they are set this way. For other parameters, wrap the value in a `JsonValue`. This illustration sends a string where a list is documented:

```java
MessageCreateParams params = MessageCreateParams.builder()
    .maxTokens(1024L)
    .addUserMessage("Hello, Claude")
    .model(Model.CLAUDE_OPUS_5_6)
    .stopSequences(JsonValue.from("STOP"))
    .build();
```